An `active` data retention exemption is the condition to verify before a platform built on Claude Platform gives zero data retention (ZDR) to an end customer who applied for it. Some platforms are told by Anthropic that their end customers apply for ZDR from the Verification Portal enrollment link. ZDR has its own conditions and status field, so the platform looks at that customer's exemption first and proceeds when it is `active`.